Thirty-one tool use block types are grouped under one union in the Claude Messages API. Among them are `BrowserNavigateToolUseBlock`, the tab-handling blocks for `list_tabs`, `new_tab`, `switch_tab` and `close_tab`, and the reading blocks for `read_page`, `get_page_text`, `read_console` and `read_network`. The union that covers all of them is called `BrowserToolUseBlock`. Some of its members by type name:

```
BrowserSwitchTabToolUseBlock
BrowserCloseTabToolUseBlock
BrowserReadPageToolUseBlock
BrowserGetPageTextToolUseBlock
BrowserReadConsoleToolUseBlock
BrowserReadNetworkToolUseBlock
```